Claude 3 Haiku was listed in Anthropic's October 8, 2024 Message Batches API announcement as the company's "fastest, most cost-effective model," with a 200K context window. For asynchronous batch processing, Anthropic priced it at $0.125 per million input tokens and $0.625 per million output tokens.